**Q: Am I right that the load check in Claude for Manufacturing's quote-build skill tells you where its hours came from, not just a total?**

That's right. The date check counts the work a job adds as setup plus run hours, broken down by work centre. For each operation, the hours come from its winning rung on the skill's hours ladder, described in `hours-ladder.md`, and the skill requires that basis to be named alongside the figure. Its sample line reads: *"Cell B: 31.4 h, rung 2, closed-job actuals"*. That line gives the work centre, the hours, the rung and the kind of data behind the number. When a load check rests on first-principles hours, the skill instructs Claude to say so.